Claude Sonnet 5.5 has five list prices that matter for costing a workload with prompt caching, the feature that stores repeated context for reuse. Per million tokens:

| Token type | USD |
| --- | --- |
| Input | $2 |
| 5-minute cache write | $2.50 |
| 1-hour cache write | $4 |
| Cache read | $0.10 |
| Output | $10 |

The cache-read rate is specific to this model. Claude Sonnet 5, for comparison, was measured at a cache-read price of $0.20 USD per million tokens.